**Q: Can the EFS program requirements wait until we know we're approved? No sense doing work early.**

Start while the application is still under review. The program requirements for Anthropic's Enterprise Frontier Safeguards (EFS, in beta) can take time to meet, and they sit directly in the path of turning EFS on: during setup in the Verification Portal, your company confirms the requirements and accepts the terms, and then asks the vendor how to set up its bucket and key. Review can take several weeks, which is time you can use.

This advice is for companies that plan to use EFS through their vendor's product. The data retention exemption, the other possible outcome of approval, involves accepting no terms.